**Q: I figure that once I let Claude on iOS read Apple Health, it automatically saves all that to memory for future chats. Right?**

No, the default is the opposite. Claude doesn't save health information to memory unless you change a setting, and granting Apple Health permission is a separate thing from that setting.

The setting is called **Include sensitive topics in memory**. If you turn it on, Claude may remember health-related context from your conversations. If you leave it off, a chat about your resting heart rate or sleep patterns doesn't lead to health information being saved to memory.

The health features themselves, which read and analyze Apple Health data in the Claude iOS app, are in beta. They're available on Pro, Max and Ultra plans and currently limited to users in the US.